"Strong indicators" is the name that the use-case-triage skill, in Anthropic's claude-for-legal privacy-legal plugin, gives to signs that an assessment should be done though it is not necessarily mandatory. The list has six entries: new technology or novel use of existing technology; children's data; combining datasets that were not collected together; data that could enable discrimination; processing users would not expect; and lookalike audiences, cross-context behavioral advertising or other tracking-based ad-tech activity. One or more of them, with no researched mandatory trigger, escalates the result to PIA REQUIRED rather than DPIA MANDATORY, flagged in the output.